A consulting firm's developer stores one row per Claude request that her screening service evaluates. She hashes bodies to avoid duplicate rows, and she also worries that someone could replay an old captured call.

Inference hooks, for Claude Enterprise organizations, give her AI security server a header for each concern. `webhook-id` uniquely identifies the delivery, equals the body's `request_id`, and serves as an idempotency key, so it can replace the hash. `webhook-timestamp` is the Unix time in seconds, as a decimal string, when Anthropic signed the request. The server should reject a value more than 5 minutes from its own clock in either direction. In Python, inside a verification function where `timestamp` holds that header:

```python
import time

TOLERANCE_SECONDS = 300

try:
    signed_at = int(timestamp)
except ValueError:
    return False
if abs(time.time() - signed_at) > TOLERANCE_SECONDS:
    return False
```